The CLAUDE.md of anthropics/anthropic-sdk-rust says that generator-owned behavior is fixed in the generator or the spec. If a local patch has to land first, the PR states that the real fix is upstream. The file separates two kinds of bug. A spec bug is a real response that the generated types can't represent: a missing field, an unknown enum member or a nullability mismatch. A generator bug is broken generated plumbing: request building, retries, SSE decoding or serialization.